To learn when a Claude model was last deprecated, read `deprecated_at` on its item in the Anthropic Terraform provider's `anthropic_models` data source. An `active` model shows `null` there, whereas `deprecated` and `retired` models carry a timestamp. The release time lives in `created_at`, with one caveat: an epoch value may stand in when the release date is not known. Both attributes are strings in RFC 3339 datetime format.

```hcl
data "anthropic_models" "dates" {}

output "deprecations" {
  value = { for m in data.anthropic_models.dates.items : m.id => m.deprecated_at }
}
```